A batch of input files needed for one day of processing can be told at upload to expire after 86,400 seconds, a value inside the allowed integer range of 3,600 to 7,776,000 seconds. Without such a setting, the Claude Files API keeps a file until `DELETE /v1/files/{file_id}` is called. Treat the timer as lifecycle management only, since expired content may be held for a limited time for safety review ahead of permanent deletion. The form field for this is `expires_in_seconds`.